**Checks weakened by a missing time zone**

Cross-midnight attribution in `daily-production-report` and cross-source correlation in `root-cause-capa` both lose strength when a row has no zoned timestamp. Claude is instructed to state this openly whenever no zone can be found for a record, and making up a time or a zone to fill the gap is forbidden. The row is flagged and its `as_of` value is marked date-only. The instruction appears in `data-consolidate`, the skill that builds the joined dataset for the Claude for Manufacturing plugin.